The rule "a class name can stay in `output_format`" has one gap in the `anthropic` Python SDK 1.x. It covers the `parse()`, `stream()` and `tool_runner()` helpers and the non-beta `messages.count_tokens()`, but not the beta token counter for the Claude API. That method only ever handled the dict form, and 1.x removed the parameter from it entirely. Calls to `beta.messages.count_tokens()` that supplied a schema dict on 0.x now pass it as `output_config={"format": {...}}`, and passing a Pydantic class as `output_format` is not an alternative there.